Can a developer switch models halfway through a Claude Managed Agents (beta) session? No. A session is a stateful interaction with a stored agent, and it keeps one model configuration from start to finish. That covers the `inference_geo` pin, and the configured `system` field is equally permanent. Skills cannot be swapped later either. Any difference from the agent's own `model`, `system` or `skills` must be chosen before the session exists, and the way to express it is an `agent` value of type `agent_with_overrides` in the create request.